**My understanding is that patent reviews are read-only through Claude with Lightbringer, and that I'd need to leave the chat to comment. Correct?**

No, you can take part in the review from the chat. The Lightbringer plugin for Claude supports collaboration on patent reviews, and it covers both reading and contributing. On the reading side, you can list reviews and read the document along with its comment threads. On the contributing side, you can respond to a review, add comments, and reply to existing ones. Comments are anchored to specific passages, so a remark is tied to the part of the document that it concerns. Note that Lightbringer asks for read consent and write consent separately.